A team building an automated newsroom sketches an org chart of agents: an editor-in-chief directs section editors, and each section editor directs its own reporters. They configure the sports editor with helpers, then try to list it under the editor-in-chief. The update fails.

Claude Managed Agents (beta) limits multiagent delegation to a depth of 1. Only the session's coordinator, the agent that hands work to others, can delegate. Its roster is the list of agents it can call, and rostering an agent that itself has the `multiagent` field set is a validation error that fails the agent create or update. This applies to either `multiagent` type, and it still applies when the rostered agent has workflows disabled.

The team has to flatten the chart. The editor-in-chief keeps `multiagent`, and every agent on its roster is one without that field set.